Launch week is approaching for a property-listing writer sold to real-estate agencies. The team will run agency requests on a Claude model that requires data retention, and it wants to give some agencies an option where nothing is kept. Its open question is the deadline for the paperwork.

This is the case for offering zero data retention (ZDR) to end customers, here the agencies: a company offers ZDR to eligible end customers when it runs their requests on models that require data retention. By default, the setup steps must be complete before any agency is offered ZDR on those models. One exception exists. If Anthropic has given the company a later date for a specific model, the steps for that model are due by that date instead. Even then, the terms might need to be accepted before the date arrives, so the later date may not postpone acceptance.